**Q: I'm a bit nervous about plugging an AI tool into our ad work. If I add the LinkedIn Ads Optimizer from Automations.app to Claude, could it edit campaigns or spend our money?**

According to its Claude marketplace listing, no. The listing for LinkedIn Ads Optimizer – Automations.app says plainly: "No account writes, uploads or spend." The plugin includes 12 skills, which the listing calls "evidence-first" and "read-only." In practice the skills audit, review, reconcile, plan and design tests for LinkedIn Ads, and the plugin itself does not write to the account, upload anything to it or spend from it. Even the budget skill, `linkedin-ads-budget-bidding`, is described as reviewing budgets and bids without changing spend.